Where should an agent's saved notes physically live, on disk or in a database? On the Claude API, that choice belongs to the developer, and either works. Claude identifies each note with something that looks like a file location, for instance `/memories/rules.md`, but no such place has to exist. Your code maps that label to whatever storage you picked. This is how paths work in the memory tool, the tool through which Claude asks your code to save and read notes outside the conversation.